**Worked example: reviewing a Zoom app plan with `/setup-zoom-oauth`**

A developer building a Zoom integration arrives with a draft plan and a failing request. She has already picked an OAuth grant, the flow by which her app will be authorized. She has also asked for a wide set of scopes, meaning permissions, and she suspects the Zoom API is at fault for the failure.

Her case suits `/setup-zoom-oauth`, a skill in the partner-built Zoom plugin from Anthropic's knowledge-work-plugins repository. The skill is meant for moments when auth is the blocker or when auth choices will shape the entire integration, and both apply here. Its scope covers app type selection, OAuth grant selection, scope planning, token exchange and refresh, and auth debugging and environment assumptions.

Measured against the skill's list of common mistakes, her plan has three problems.

The grant came too early. She had not yet clarified the actor and tenant model, and the skill names choosing a grant at that stage as a mistake. She needs to establish who is authorizing whom and then revisit the grant.

The scopes are too broad for what is known. Her exact workflow is unconfirmed, and the skill warns against asking for broad scopes in that state. Once the user flow is fixed, she should identify the minimum scopes it requires.

The diagnosis skipped a check. She treated an auth failure as an API failure without examining her app configuration, which the skill says should be checked first.